Knowing what you want and being able to recognize quality are the two things that creative direction depends on. They matter for anyone working with AI, because AI moves effort away from executing the work and toward directing it. This shift from execution to direction is one of the key takeaways of the Production Lens lesson in AI Fluency for Creative Work, a course on Claude Academy.